Wen leads a Working Group and is writing the case that its Model Context Protocol (MCP) add-on is ready to be called finished. Her evidence so far is one server written by her own team.

SEP-3392 (Extension Lifecycle, created 2026-09-25) asks for more in the Extensions Track SEP that moves an extension to Stable. That SEP MUST link the earlier Beta SEP and the extension's location, and show real use through the known-implementations list, the public list of implementers and their feedback that Extension Maintainers SHOULD keep during Beta. It MUST show two independent implementations that interoperate, at least one client-side and one server-side, so Wen needs an independent client. It MUST also carry a conformance scenario meeting SEP-2484's requirements for a Standards Track SEP. The only exception to the scenario is an extension with no observable protocol behavior.